# Questions about a stuck page and the browser use tool

*Claude clicked a search button through the Claude API's browser use tool (`browser_toolset_20260801`), and the page shows a spinner. Are more screenshots the only option?*

No. Two optional members let Claude diagnose a misbehaving page without repeated screenshots. `read_network` can reveal a failed request behind the spinner, and `read_console` can reveal a script error behind an unresponsive button. They are off by default, so enable them only if your application implements them and the task needs them, for example with `"configs": {"read_network": {"enabled": true}}`.

*What should my application return for them?*

Return text with one line for each entry gathered since the last read of that tab. A network line gives the method, URL, status, MIME type, and timing. A console line gives a log, warning, or error entry.

*Can I forward the log lines unchanged?*

Filter them first. The page controls this content, and secrets are common in it, such as a token in a request URL. Redact credential-like values that shouldn't enter Claude's context, and shorten very long entries.

*Do other page-supplied strings need similar care?*

Yes. Your application reports open tabs in a `browser_state` block, and the titles and URLs there come from pages and are rendered into text that Claude reads. They are a route for prompt injection. Because the API prints tab URLs verbatim, sanitize them before you fill in `tabs`.

*The API already limits length and characters in that block. Is that enough?*

It isn't. Those limits are a minimum and not a defense, so your own sanitizing is still needed.